Whether the input is a transcript, a voice memo, a photo or a drawing, nine labeled lines come out. Customer records who it is and who signs. Wants gives the job in their words. "Scope, clear" holds what is definitely in, and "Scope, fuzzy" what is implied but not stated. Constraints covers access, timing, code and site conditions. Out of scope lists explicit exclusions, Dates the deadlines and start windows, Budget signal anything said about money, and Gaps what is missing and would change the price. This unvarying output is the discovery extraction step of the proposal-builder skill in Anthropic's Small Business plugin.